**Comparison: preloading context versus reading it just in time with the Claude memory tool**

Consider a coding agent on `claude-opus-5-6` that works on one repository for many hours. There are two ways to supply it with what it has learned so far.

*Preloading.* The application places all relevant information in the context window, the text that the model works from in a request, before the task begins. In a long-running session, that material can overwhelm the window.

*Just-in-time retrieval.* The application enables the memory tool on the Claude API, which gives Claude a directory of memory files that persist between sessions. Claude can create, read, update and delete them. The agent records findings in files and reads a file back only when it is needed, so the active context stays centered on the task at hand.

The second approach needs a way for Claude to discover what is stored. On Claude 4 and later models, enabling the tool causes Claude to check its memory directory automatically before starting a task. The check arrives as an ordinary tool call that the application must run:

```json
{
  "type": "tool_use",
  "id": "toolu_01C4D5E6F7G8H9I0J1K2L3M4",
  "name": "memory",
  "input": {
    "command": "view",
    "path": "/memories"
  }
}
```

With the listing in hand, Claude can request the files that are relevant.

Three needs point toward the memory tool. One is project context that must survive across multiple agent sessions. Another is the wish to apply lessons from past interactions, decisions and feedback to new tasks. The third is a knowledge base that grows over time and should not have to sit in the context window in full.